A 97% drop in initial critical errors, together with cost and latency reductions of more than 30% and no loss in output quality, is the result that Yusuke Kaji gave Anthropic when asked about agent quality over time on Claude Managed Agents. Kaji, Rakuten's General Manager of AI for Business, said the agents adapt by avoiding mistakes they have already seen in earlier sessions. The numbers come from Rakuten's pilot of agents with memory.